Twice now, someone at a surf-forecast app has pasted the wrong credential into the job that manages workspaces, so its developer wants a sanity check at startup. The job is meant to use a Console Admin API key, the stored secret that manages a Claude Console organization. Such a secret always begins with `sk-ant-admin01-`, so a few lines of Python catch the mix-up:

```python
import os

secret = os.environ["ORG_ADMIN_SECRET"]
if not secret.startswith("sk-ant-admin01-"):
    raise SystemExit("Not a Console Admin API key")
```

The same developer should add a rule for whoever creates the key. After an admin clicks **Add** on the Admin keys page, the Claude Console displays the full secret a single time. It has to be copied at that moment and saved in the team's secrets manager, since returning to the page later won't reveal it.